**`WebSearchToolResultBlock` vs `WebSearchResultBlock` in Claude responses: same thing?**

No, although the names differ by a single word. Both appear in responses where Claude has used its built-in web search tool, as taught in the Claude Academy course "Claude with Google Cloud's Vertex AI". The `WebSearchToolResultBlock`, with "Tool" in its name, contains the search results. A `WebSearchResultBlock` is one individual search result, and it has a title and a URL. If you want to show users a list of the pages Claude found, the titles and URLs come from the individual `WebSearchResultBlock` items, while the `WebSearchToolResultBlock` is where the results are contained.